# Design note: removing ownerless workspace keys from our Claude API integrations

## Problem

An audit found three places that call the Claude API with a legacy workspace key: a production service, a script that one developer runs on her laptop, and a shared report generator on a standalone server. A workspace key acts as no one, and it goes on working after the people who set it up have left. Two of ours were set up by former colleagues. Replacing these keys improves security and observability.

## Rule

On Claude Platform, the right replacement follows from where the code runs, so each of the three cases gets its own answer.

## Decisions

**Production service.** This workload has an identity provider, so it moves to Workload Identity Federation. That method needs no long-lived key.

**Laptop script.** Code that a developer runs on her own computer should use CLI sign-in, so we will switch the script to that and issue no new key for it.

**Report generator.** The server has no identity provider, and it isn't anyone's own computer. Code in this remaining category takes a personal key or a service account key. A personal key acts as the person who owns it and stops working when that person leaves the organization. A service account key acts as a service account and survives one person's departure. The generator is shared and unattended, so it gets a service account key.

## Result

| Integration | Replacement |
|---|---|
| Production service | Workload Identity Federation |
| Laptop script | CLI sign-in |
| Report generator | Service account key |